A prototype that tags reader letters for a regional newspaper was built against the Claude API. Now the paper's parent group wants it hosted elsewhere: one division works on Google Cloud, another on Microsoft Foundry. The developer wonders whether the tidy, schema-shaped replies the prototype depends on exist there, or whether a fallback parser has to be written.

Those replies come from structured outputs, the feature that makes Claude's response follow a JSON schema sent with the request. It is stable on the Claude API and stable on Microsoft Foundry. On Google Cloud there are two variants, Claude Models on Google Cloud (Anthropic managed) and Claude Models on Google Cloud (Google managed), and structured outputs are stable on both. The Google Cloud division can use either variant, and each division should run a supported model, for example `claude-sonnet-5-6`.